**I have the header name for a Claude beta feature. Where does it go in my TypeScript message call?**

Put it in the `betas` field, and send the message through the client's `beta` property. In the Anthropic TypeScript SDK, that property exposes most beta API features, so the call is `client.beta.messages.create()`. The beta header is the identifier that enables one particular beta feature. Both parts appear in this example, which enables context editing:

```typescript
const client = new Anthropic();
const response = await client.beta.messages.create({
  model: "claude-opus-5-6",
  max_tokens: 1024,
  messages: [{ role: "user", content: "Plan a three-day trip to Lisbon" }],
  betas: ["context-management-2025-06-27"]
});
```

For a different beta feature, list that feature's own header in the array.